**Gumroad: a flat company and the tooling it needed**

Gumroad is an e-commerce platform on which digital creators sell digital products directly to their audience. Its founder and CEO, Sahil Lavingia, runs it as a remote-first, cooperative company, and he describes its way of working as "a unique model where team members, including customer support staff, contribute to product development."

A structure this flat has a practical consequence. When people outside engineering are expected to shape the product, they need some way to carry out technical work. Anthropic's customer case study on Gumroad identifies this gap directly: the flat structure encouraged innovation, but it also created a need for tools that help non-technical staff contribute to technical tasks.

Gumroad used Claude, Anthropic's AI model, to fill that need, and it chose Claude 3.5 Sonnet for its coding work. The case study frames the goal as letting every team member have a meaningful impact on the product. It names three outcomes: improved customer support, faster shipping of features, and a "just fix it" culture across the company.

The clearest change appeared in how support issues were handled. Triage is the sorting and assessment of incoming problems. According to Lavingia, "Our customer support team uses Claude to triage and often fix issues, reducing the load on our engineering team." Support staff at Gumroad could therefore take on tasks that had previously required an engineer to step in.